Dense data, overloaded terminology, complex calculations and zero tolerance for error make finance one of the most demanding environments for AI. Those difficulties were the reason that the team at Kepler picked the field on purpose for its first work, according to an Anthropic article dated April 30, 2026. Although Kepler Finance serves financial analysts, the underlying Kepler platform, built with Claude as its interpretation layer, was designed to be domain-agnostic.